Filing, not-filing and waived are the three outcomes that can be recorded for a comment period in Anthropic's regulatory-legal plugin (claude-for-legal repository). Each is logged with a short rationale, such as "Rule doesn't apply to our model" or "Filing comment on Section 3", and logging it updates the comment tracker. The command identifies the item by its ID, which in this example is CMT-001:

```
/regulatory-legal:comments --decide CMT-001
```

This is the decision-logging form of the plugin's `comments` skill.